**Q: If I run `/claude-for-msft-365-install:bootstrap`, will it start writing code right away?**

The command, part of the claude-for-msft-365-install plugin, instructs Claude to ask first. Before walking through the spec, Claude is told to work out whether you only want to understand the bootstrap endpoint (the HTTPS handler that gives the Claude Office add-in its per-user config) or are building one.

If you just want to understand it, Claude answers from the guide, on questions such as the response shape, how `{{...}}` works, or CORS trouble. If you are building, Claude asks whether it is a new handler or an existing one, and whether it runs on Lambda, Cloud Function, Express, Python or something else. Only then does it move to scaffolding.